Once a flagged message is more than 28 days old, the beta Safety Cases API in Anthropic's Compliance API reports `null` for its user profile, just as it does for a message that has none. Safety Case files in your own cloud bucket handle the no-profile situation by omitting the key altogether. The field is `user_profile_id`, and it sits beside `item_id` (for example `msg_01XFDUDYJgAACzvnptvVoYEL`) in each entry of a Safety Case's `transcripts`.